# Retrieval Augmented Generation: the basic idea

Large documents create a practical question for anyone building on Claude. Suppose an analyst has an 800-page financial report and wants to ask, "What risk factors does this company have?" The answer is somewhere in those pages, but Claude can only use it if the right information reaches the prompt. Getting that information there is the problem that Retrieval Augmented Generation (RAG) is meant to solve.

## The direct approach

The first idea most developers have is to extract all of the report's text and paste it into the prompt next to the user's question. This runs into three difficulties:

- **A hard limit.** Claude can process only so much text, and the document may exceed that amount.
- **Reduced effectiveness.** Claude becomes less effective when prompts are very long.
- **Cost and time.** A larger prompt costs more money and takes longer to process.

The second and third difficulties matter even when the document fits under the limit.

## The RAG approach

RAG avoids sending the whole report. It splits the work into two stages. In a preprocessing step, the document is divided into smaller pieces called chunks. Later, each time a user asks something, the application finds the chunks that are relevant to that question and places only those in the prompt to Claude.

Two users asking different questions about the same 800 pages can therefore produce two different prompts. Each prompt carries the most relevant sections for its own question and omits the rest of the report.